**Q: I came across a folder called sentry-autofix in Anthropic's quickstarts repo. What does it actually do?**

It turns a new Sentry error into a GitHub pull request. The project lives in `managed-agents/sentry-autofix` in the anthropics/claude-quickstarts repository, under the title "Sentry × Claude Managed Agents: fix production errors with a pull request". It is built on Claude Managed Agents, which are agents Anthropic runs for you with server-side sessions and sandboxed tools. When an error lands in Sentry, a session reads the stack trace and the root cause analysis from Seer, Sentry's paid add-on, through the Sentry MCP server. The agent then reproduces the bug with a failing test in a clone of your repository, fixes it, and opens the pull request for you to review.